A logistics startup runs an agent on Claude Managed Agents that drafts customs paperwork. The team has a written procedure for each shipment type, and a developer has been writing application code that guesses which procedure to paste into the prompt.

Skills replace that routing code. In Claude Managed Agents (beta), a skill is a reusable, filesystem-based resource that carries domain-specific expertise: workflows, context, and best practices. Adding skills turns a general-purpose agent into a specialist, here one that knows the company's customs procedures.

The developer does not have to trigger a skill by hand, because the agent uses its skills automatically when they are relevant to the task. That holds for every kind of skill, whether pre-built by Anthropic, authored by the team and uploaded to the workspace, or loaded from a GitHub repository mounted on the session.